**`TranscriptionManager`**

`TranscriptionManager` is the C++ class that wraps Zoom Video SDK live transcription in the Windows example of the partner-built Zoom plugin (Anthropic's knowledge-work-plugins repository). Its constructor takes an `IZoomVideoSDK*`, and its header pulls in the SDK as follows:

```cpp
#include "zoom_video_sdk_interface.h"

USING_ZOOM_VIDEO_SDK_NAMESPACE
```

Control methods are `StartTranscription`, `StopTranscription` and `IsTranscribing`. Language methods are `SetSpokenLanguage`, `SetTranslationLanguage` and `GetAvailableLanguages`. `SetMessageHandler` registers a caption handler, while `OnStatusChanged`, `OnMessageReceived`, `OnOriginalLanguageReceived` and `OnError` handle callbacks passed on from the delegate.